`claudeCode.newLook` is the VS Code setting that controls New Look, the redesigned chat panel and sessions list in the Claude Code extension for VS Code. It appears as New Look in VS Code settings. To enable the redesign, check it on the User tab of VS Code settings and then reload the window. The same setting is used to turn New Look off.

```
claudeCode.newLook
```